Priyanka is writing an onboarding note for new analysts and wants a list of the skills available in their Claude Code sessions. She copied the output of `/skills`, but a colleague pointed out a skill in use that wasn't on her list.

The gap comes from what each command covers. In Claude Code, `/skills` lists the available skills from three sources: project, user, and plugin. Bundled skills are not part of that listing.

To see bundled skills, Priyanka should run `/context`, the command that shows everything occupying the session's context window by category. Its skills section includes the bundled skills that `/skills` leaves out. A skill missing from `/skills` may therefore simply be a bundled one, and the skills section of `/context` is where she can check.